**Q: How do I verify that machines that shouldn't reach my Claude Code self-hosted runners can't connect in?**

Use the runner's `/healthz` endpoint in two steps. This check is part of setting up the self-hosted Agent Proxy, which is in public beta.

First, confirm that a running runner's `/healthz` answers on loopback, that is, from the runner's own machine or pod. Second, send a request to it from a machine or pod that the setup's network table (the list of network paths each machine uses) doesn't allow, and confirm that the request fails.

This covers inbound access. Outbound traffic is tested separately with the egress check script, `egress-check.sh`, which checks that the proxy answers and that paths such as DNS and outside hosts are blocked.